A wedding photographer wants Claude to sort thousands of image files into folders by event. He hesitates because the job may involve running code on his laptop, and he wonders how far that code could reach.

Claude Cowork, the feature of Claude Desktop for handing off multi-step tasks such as file organization, sets three boundaries. First, when Cowork runs code on the computer, it uses an isolated virtual machine. Second, it reads and writes files only in the folders that the user connects. Third, its network access follows the user's egress settings, which govern outbound connections.

For this job, he connects just the photo folder and leaves the others unconnected, which keeps them outside what Cowork can read or change. Cowork is available on the paid plans (Pro, Max, Ultra, Team and Enterprise) in Claude Desktop for macOS, Windows and Linux (beta).